**Questions Enterprise admins ask about the November 16, 2026 default for Chat and Cowork unified**

Chat and Cowork unified is the Enterprise plan setting for the new unified Claude experience, in which chat and Cowork share one conversation. It isn't available yet with zero data retention (ZDR), the HIPAA-ready configuration, or customer-managed encryption keys (CMEK).

**We turned the setting off. Will the default override us?**
No. The setting turns on by default on November 16, 2026 only where no admin has turned it on or off. An earlier choice stays.

**We never touched it, but Cloud code execution and file creation is off. What happens?**
Nothing turns on while that capability or Chat is off. After November 16, the new experience turns on as soon as both are on.

**Can it be reversed?**
Owners and Primary Owners can turn it off at any time in Organization settings > Capabilities.

**If we turn it on ourselves, who does it, and who gets it?**
An Owner or Primary Owner turns it on for the organization. That covers members with the User, Admin, Owner or Primary Owner role. Members on a custom role are covered only when their role includes Chat and Cowork unified as well. Anyone who doesn't see it right away should refresh the Claude app.

**Must Cowork in the cloud stay on for tasks that members already ran in the cloud?**
No, and neither must Cowork. Those earlier cloud tasks keep working with Chat and Cowork unified as long as the role has Chat and Code execution and file creation, with Scheduled tasks added for the scheduled ones. Earlier tasks that ran on members' computers differ, because they still need Cowork.